The **Claude Ship Admin** permission lets a member manage Claude Ship, the set of agents for GitHub pull requests, without being an Owner. On the Enterprise plan, an Owner grants it to delegate administration. Holders can set up and manage Code Review, PR Steward, and Claude Approvals for all repositories and view the agents' analytics. The permission doesn't allow them to add usage credits, through which the agents are billed, or to change organization spend limits.